# Worked example: one Linear project, one Slack channel

A mobile team wants Claude, through Claude Tag, to file Linear tickets from `#mobile-bugs`. Priya holds the **Claude Tag Admin** permission (the **Owner** role also works), so she can add the connector, which is Claude's own credential for the tool.

**Scoping the account.** The connector offers no project selector; it reaches exactly what the connected account reaches in Linear. Priya creates a dedicated user seat for Claude, adds it to only the project it needs, and takes a personal access token from that seat. For a Confluence space she would grant the service account read access to just the spaces or pages Claude should see, and for Google Drive she would share only the relevant folders with the dedicated Google account.

**Connecting in one place.** She skips the **Claude's connectors** tab. In **Organization settings > Claude Tag**, under **Claude's access**, she selects **Channels** and opens the page for `#mobile-bugs`. There she clicks **Add** under **Claude's access** and selects **Connector**. On the dialog's **Connectors** tab she picks Linear under **Connect new**; an unlisted service would call for **Custom connector**. After **Continue**, she enters the token and clicks **Connect**.

**The result.** The credential exists for `#mobile-bugs` alone. Had she started from the workspace's page, every channel in that workspace would have it.

**Extending it.** Later `#mobile-releases` needs the same credential. Priya opens the connector's page and, under **Assign access**, selects **Add place** because that channel isn't listed, then picks the credential in its row.